A contractor's building-permit status checker maps each action name from Claude to a handler function. After switching off drag gestures in the request, the developer deleted that handler, and the lookup now throws an exception on any name it doesn't hold.

That lookup needs a fallback. In the browser use tool (`browser_toolset_20260801` on the Messages API), disabling a member tool through `configs` removes it from the definition Claude receives:

```json
{
  "type": "browser_toolset_20260801",
  "configs": { "left_click_drag": { "enabled": false } }
}
```

Removal from the definition doesn't guarantee that the model, `claude-opus-5` in this product, never names the member. Because this is a client toolset, the application's executor runs every call and nothing runs on Anthropic's side. If a call to `left_click_drag` arrives anyway, the executor should skip the drag and answer the call with an error result rather than crash.